**What does "thinking.type.enabled is not supported for this model" mean?**

*I inherited a Python service written for Claude Opus 4.5. Pointing it at `claude-opus-5-6` gives me this, and I don't know the codebase well enough to see why:*

```text
"thinking.type.enabled" is not supported for this model. Use "thinking.type.adaptive" and "output_config.effort" to control thinking behavior.
```

Search the service for `budget_tokens`. Somewhere it sends a thinking budget, written in the Python SDK as `thinking={"type": "enabled", "budget_tokens": 10000}` or with some other number. Models such as Claude Opus 4.6, 4.5 and 4.1 took budgets in that form. Claude Opus 5.6 rejects them, so a request with `thinking: {"type": "enabled", "budget_tokens": N}` ends in the 400 error you pasted. Picking a different N won't help, because the `enabled` type itself is unsupported. As the message says, switch the type to `"adaptive"` and control thinking through `output_config.effort`.